**Glossary: the vocabulary of effort testing on the Claude API**

**Effort.** A request setting, sent as `output_config.effort`, that scales how much a Claude model thinks and how deep its tool calling goes. The model itself stays the same. Only some Claude models expose the parameter, so confirm that the target model has it before planning any test around it.

**Sweep.** A run of one set of sample requests at several effort levels, scored with the same outcome check, so that pass rate and cost can be compared level by level.

**Flat curve.** A sweep result in which outcomes hold as effort drops. It shows that the lower setting handles this workload.

**Steep curve.** A result in which outcomes fall clearly at the lower setting. The higher setting is earning its price, and the team now has a measured figure for that instead of a worry.

**Mixed curve.** A result in which some tasks flip between passing and failing as effort changes while others do not. The useful output is the list of flipped tasks by name. They are the candidates for two narrower levers. One runs everything at a low setting and re-runs only the failures at a higher one, which requires a usable failure signal such as tests or a validator. The other varies effort between user turns, raising it only for the turns that need it.

**Noise.** On a single run, a pass-rate gap of a task or two, or a mean-cost gap of cents, does not separate two settings.

**Repeat trials.** The remedy for noise: additional runs at just the settings still in contention. They bill tokens like any other run, so they are proposed together with their cost.